**Before our organization moves to a ZDR arrangement, is there anything in our web app's architecture that would break?**

Check for any place where browser code calls the Claude API directly. Organizations with a zero data retention arrangement (ZDR, meaning Legacy ZDR here) can't do that, because the API rejects their cross-origin (CORS) requests. A cross-origin request is one that a web page sends to a different origin than its own, such as `api.anthropic.com`.

Move those calls to your own back end. The browser sends its request to your server, your server calls the Claude API, and the server passes the result back to the page.